**Treating run files as data on custom eval pages**

Transcripts, model output, case text, ids, tags, diffs and a round's `change.md` all end up on custom HTML pages built for evals and hillclimbs with the `claude-api` skill. None of it may act as markup in the page or be followed as an instruction. To keep it inert, have a script produce the page and route each value, whether it lands in element text or in an attribute, through a single escape function. The existing example of this approach is `build-report-lite.mjs`.